**What to include in a Claude IP allowlist**

An IP allowlist for a Claude Enterprise organization is built from CIDR ranges, which are blocks of IP addresses such as `10.0.0.0/8`. The list should include office locations, VPN exit points and any other approved access points. Completeness matters, because omitting required CIDR ranges could result in users getting locked out of Claude. IP allowlisting is available for Enterprise plans only.